How often does a complex task done with AI come out right? Claude Academy calls that rate task success, and it is the visible sign of a person's ability to finish hard work with AI. A leader will find no set checklist of abilities, because only the goal of a successful task is constant. Within the AI fluency ecosystem, Claude Academy's three-lever framework for organizations, this lever is named skills.